Rafael is testing an Agent SDK application and sends a made-up slash name, expecting the `Unknown command` reply he knows from his terminal. Claude responds conversationally instead, and his test fails.

The test assumes the wrong behavior. Claude Code answers an unmatched `/` name with `Unknown command` only in an interactive terminal session. Everywhere else it passes the prompt to Claude as a normal message, along with a note that the command didn't run. Those sessions include `-p` runs, Agent SDK applications, the Code tab of the Desktop app, the chat panel of the VS Code extension, cloud sessions and cloud scheduled tasks.

One exception matters for his test plan: a built-in command that can't run in one of those sessions isn't sent to Claude, and Claude Code answers that the command isn't available. Before v2.1.274, only cloud sessions and cloud scheduled tasks forwarded unmatched names.